**Q: What kinds of rules actually belong in REVIEW.md for Claude's Code Review?**

REVIEW.md sits in your repository root and gives review-specific rules to Code Review for Claude Code, the GitHub pull request reviewer on Team and Enterprise plans. Four kinds of content fit there:

- Company or team style guidelines.
- Language- or framework-specific conventions that your linters don't cover.
- Things Claude should always flag, for example "any new API route must have an integration test."
- Things Claude should skip, for example "don't comment on generated code."

An always-flag rule like the integration test example is useful because Code Review focuses by default on bugs that would break production and not on missing test coverage. The rules in REVIEW.md are additive on top of those default correctness checks.